The values `.` and `60s` are the defaults to know when running the command-line worker of a self-hosted Claude Managed Agents environment. Tool calls operate in `.`, the current directory, and are sandboxed to it unless `--workdir` names another place, such as `--workdir /workspace`. The `60s` value belongs to `--max-idle`. Both flags are options of `ant beta:worker poll` in the `ant` CLI, a command that accepts `--log-format` as well.